A college IT coordinator, Tomasz, gets two questions in one morning. A lecturer wants Claude to search her university mailbox, and a visiting tutor wants to do the same with his personal Microsoft account. Both are asking about the Microsoft 365 connector for Claude, and the answer depends on the account type.

The lecturer's login is a work or school account. Such accounts require a Microsoft Entra tenant, and they are the ones that admin setup applies to: a Microsoft Entra Global Administrator has to consent for the tenant before she can connect.

The tutor's personal Microsoft account needs no admin setup at all, so Tomasz has nothing to configure for it. There is one limit to pass along: personal Microsoft accounts aren't shown on Claude Team and Enterprise plans, so the tutor won't find that choice in a Team or Enterprise organization.